Prompt injection detection, blocking of PII (personally identifiable information) and token budget rate limiting are the three protections grouped under one deprecated skill in the Arcjet plugin for Claude. They apply to AI/LLM endpoints as well as to code paths that do not run over HTTP. The skill in question is `add-ai-protection`, and the plugin's listing names the `arcjet` skill as its replacement.